**How do I tell what kind of thing `stream.Current()` handed me?**

*Newish to Go here. In my Claude API streaming loop I get an event each time around, but I can't work out which sort of event it is, or what's inside it.*

With a plain stream from `client.Messages.NewStreaming` in the Go SDK, `stream.Current()` returns the event, and a type switch on `event.AsAny()` reveals its concrete type. A content block delta event holds a `Delta` whose own concrete type is found the same way, with a second switch nested in the first:

```go
event := stream.Current()
switch eventVariant := event.AsAny().(type) {
case anthropic.ContentBlockDeltaEvent:
    switch deltaVariant := eventVariant.Delta.AsAny().(type) {
    case anthropic.TextDelta:
        fmt.Print(deltaVariant.Text)
    }
}
```

The outer switch identifies the event, and the inner one identifies the delta. This block goes inside `for stream.Next() { ... }`.